An IP asset can still lapse even though a register shows its deadline as "filed", because an incorrect record does nothing to move the real deadline. A missed due date, the wrong entity size or the wrong specimen of use are the example errors. For that reason, a non-lawyer marking a trademark §8 declaration or §9 renewal, a patent maintenance fee payment or an international annuity as filed meets the consequential-action gate, a confirmation step in the portfolio skill of the ip-legal plugin in Anthropic's claude-for-legal repository.